A Go service at a vehicle-leasing company labels Claude spend rows with project names by calling Get Chat Project Usage. Every ID that starts with `chan_` stays unlabelled.

The service is calling the wrong endpoint for those IDs. When a Usage and Cost Analytics API report by project and project tag (beta, header `analytics-usage-cost-2026-08-24`) lists a `chan_` ID, the name comes from Get Project Usage, not Get Chat Project Usage. The field is `project_name`, which Go exposes as `ProjectName`.

Some gaps will remain. The name is `null` for a private project, a deleted project, or a project with no name. Go shows that as `""`, Python as `None`, Ruby as `nil`, and Java as `Optional.empty()`. Those IDs might not be matchable to names, so the service needs a fallback, such as displaying the raw ID.